Pine Labs Payments Assistant, which connects Claude to a Pine Labs merchant account, keeps its payments, settlement, subscription and reporting tools read-only. Those tools retrieve the merchant's data and explain it. The plugin's listing in the Claude marketplace states a further limit that covers every tool: "No tool in this connector can move funds, issue refunds, or modify your account."